**I'm starting a brand-new project with an automated test suite. Sounds like the sort of job Ralph Loop is meant for, right?**

Yes, that matches one of the cases its Claude plugin marketplace listing names. Ralph Loop implements the Ralph Wiggum technique, which runs Claude repeatedly on the same prompt until the task is complete. The listing calls the technique ideal for three kinds of work: well-defined projects with clear success criteria, greenfield development with automated verification, and any task amenable to iterative refinement. Greenfield means built new, so a fresh project checked by automated tests falls under the second kind. The listing also says Claude can refine its work based on test failures between iterations.